**One conversation, two turns: a billing timeline for server-side fallback**

A support assistant calls the Claude API with `claude-opus-5-5` as its first model. It sends the `fallbacks` field and the beta header `server-side-fallback-2026-07-01`, which turn on server-side fallback: the API retries a refused request on a different model and hands back one response. The feature is in beta, both on the Claude API and on Claude Models on Google Cloud (Anthropic managed).

**Turn 1.** Suppose `claude-opus-5-5` declines before writing anything and a fallback model answers. The answer is billed. Whether the refusal costs money depends on its category, since a decline with no output is charged only in the billed categories. The API also applies fallback credit on its own. To see it, open the fallback attempt's entry in `usage.iterations`, the per-attempt record, where the credit appears as cache reads replacing cache writes. A forecast shouldn't count on it, because the credit may come to zero.

**Turn 2.** The user follows up, and the assistant includes `fallbacks` again. Sticky routing now skips `claude-opus-5-5`. A skipped attempt isn't billed, so the application avoids paying for a try that would probably have been declined. This turn gets no fallback credit, because turns served by sticky routing never do.

| | Turn 1 | Turn 2 |
| --- | --- | --- |
| First model | Declined with no output; billed only in billed categories | Skipped; not billed |
| Answering model | Billed | Billed |
| Fallback credit | Applied, possibly zero | None |

One further case is free on any turn: an attempt that couldn't start is never charged.